**Q: I'm the only lawyer handling AI here and there's nobody above me for this stuff. I assume the ai-governance-legal onboarding still lets me say that the buck stops with me?**

Yes. The `cold-start-interview` skill in Anthropic's ai-governance-legal plugin has Claude ask who signs off when a review turns up something needing a more senior person, and "I decide myself" is one of the answers it invites. You can also give a name or a role, such as the GC, the Chief Privacy Officer or your boss. The question lists four triggers for escalation: a vendor AI agreement with training-on-data or liability issues, an AI use case that doesn't fit your registry, a regulatory gap that needs a decision, and a call above your authority.